**Our Java service downloads public datasheets, base64-encodes them, and sends them to the Claude API. That feels like wasted work. Can we skip the encoding?**

You can. The `DocumentBlockParam` builder in the Claude Java SDK, which describes a document content block, has two alternatives to embedded base64 data. For a PDF that lives at a web address, pass a `UrlPdfSource` to `.source(...)`. For a document stored with the Files API, call the `.fileSource(id)` shortcut with its ID.

```java
// PDF at a URL
DocumentBlockParam fromUrl = DocumentBlockParam.builder()
    .source(UrlPdfSource.builder().url("https://...").build())
    .build();

// Files API document
DocumentBlockParam fromFile = DocumentBlockParam.builder()
    .fileSource(id)
    .build();
```

Your datasheets already have addresses, so the URL form is the one that fits. Both forms produce a `DocumentBlockParam`, so the code that wraps it in `ContentBlockParam.ofDocument(...)` stays as it is.